**Making tool output easy for Claude's code to parse**

A script that reads `file_info["size"]` depends on knowing that the tool returns JSON with a numeric `size` field:

```python
file_info = json.loads(await get_file_info({"path": path}))
if file_info["size"] < 10000:
    content = await read_full_file({"path": path})
```

For that reason a tool's description should spell out its JSON structure and the type of each field. The response itself should be machine-readable and trimmed to the data that is needed, keeping processing overhead low. These practices apply to programmatic tool calling on the Claude API, where Claude deserializes results in Python code run by the code execution tool, version `code_execution_20260120` or later.